Naming a workspace in the provider block is off limits when that block authenticates to the Claude API with an organization-level credential, for example an `org:admin` profile. Starting with version 0.2.0 of the beta `anthropics/anthropic` Terraform provider, a single kind of credential escapes the restriction: an API key with no workspace scope that is not an Admin API key. That key acts in the named workspace. The argument these rules govern is `workspace_id`.